`thinking_delta`, the delta type that carries a thinking block's text in a Claude Messages API stream, can have an empty `thinking` string. This happens in two cases. When the thinking display setting is `"omitted"` or `"updates"` (beta), a block that holds reasoning still streams at least one empty delta, followed by its signature. A block that does have text can also begin with empty deltas. Stream-reading code should expect both.